**Q: I want to use the `updates` thinking display mode from Go. Which version of anthropic-sdk-go do I need, and is the mode stable?**

You need version 1.67.0 of the Anthropic Go SDK or later. That release, dated 2026-08-26, added `updates` as a thinking display mode and marked it as beta, so it arrived as a beta feature. Version 1.67.0 made two other additions: support for the Organization API endpoints, and values for the `anthropic-beta` header that the SDK had been missing. If your code also calls the Organization API from Go, 1.67.0 is where that support started. Those endpoints became generally available later, in version 1.77.0 (2026-09-30).